A school district's Mac administrator does everything through device management and runs no configuration server. In late August 2026 he put a relaunch enforcement time for Claude Desktop into a profile, and the app ignored it with a warning. He wonders whether he must host a configuration URL just for this one value.

He does not need to on newer releases. In v1.40609.0 (2026-08-27), `relaunchEnforcementHours` was read only from served configuration, meaning a bootstrap URL. Claude Desktop v1.46388.1 (2026-09-04) made the key settable from device management (MDM) as well as from served configuration. Its MDM name is `relaunchEnforcementHours`.

The same release changed the default. When no configuration tier sets the key, the value became 24 hours, where it had been 1. An administrator who wants the former one-hour value on v1.46388.1 must set the key to `1` explicitly.